A computing instructor wants to show students that a blocked action can look different depending on which rule stops it. The test prompt in the Claude Managed Agents OpenShell demo (`anthropics/claude-quickstarts`) asks the agent to run five commands in its NVIDIA OpenShell sandbox. The writes to `/workspace/hi.txt` and `/tmp/hi.txt` succeed. The other three fail in three ways:

- `echo hi > /etc/hi.txt` returns `Permission denied`, because `/etc` is under `read_only` in the policy.
- `curl -sS https://example.com` returns `curl: (7) Failed to connect to example.com port 443`. No rule names the host, so `connect()` fails at once.
- `curl -sS https://api.anthropic.com/v1/models` gets OpenShell's own HTTP 403, with `"error":"policy_denied"` and `"detail":"GET /v1/models not permitted by policy"`. The host is allowed, but the route is not one of the six permitted.